**Question:** Does Claude's schema guarantee cover the arguments it passes to my tools, or only its final reply? And which models had it first?

**Answer:** Both are covered by structured outputs, a feature that provides guaranteed schema conformance. It launched in beta on November 14, 2025 in two forms: JSON outputs for structured data responses, and strict tool use for validated tool inputs. The launch models were Claude Sonnet 4.5 and Claude Opus 4.1, and you enabled it with the beta header `structured-outputs-2025-11-13`.

That header describes the beta period. On January 29, 2026, structured outputs left beta on the Claude API for Claude Sonnet 4.5, Claude Opus 4.5, and Claude Haiku 4.5, with no beta header required. On that date they remained in beta on Amazon Bedrock and Microsoft Foundry.